Finding out which users belong to a given session in the Zoom Cobrowse SDK API is done with a GET request on the session's `users` path, where `{sessionId}` stands for the session in question.

```
GET /cobrowsesdk/sessions/{sessionId}/users
```

The rest-api skill of the partner-built Zoom plugin for Claude records this endpoint in `cobrowse-sdk-api.md` under the operation ID `Listsessionusers`.